**What access-control work comes with self-hosted Claude Managed Agents 0.20.0? We run a custom authorization service, and a downstream service reads session metadata from agent tokens.**

Both setups need attention. For your own authorization service, update its rules and your settings for the new release. If you don't, either the server doesn't start, or the rules permit more than you intend.

For the downstream service, the concern is impersonation. Version 0.20.0 let a user with the `developer` role set session metadata, and a service that trusts that metadata in headers or agent tokens can be fooled into treating the developer as someone else. Review who holds `developer` and keep the role only for people you trust.